NetDocuments is a plugin listed in the Claude marketplace, at claude.com/marketplace/plugins/netdocuments. Its listing carries the tagline "Securely access your documents in NetDocuments" and says that users can search and retrieve documents from their NetDocuments repository directly from Claude. The claim of secure access comes from the listing itself. An "Add to Claude" link appears on the same page.